**Q: A contract clause that starts with a dash can show up as a formula error in a Google Sheet. How does the tabular-review skill avoid that?**

It escapes the quote. The Google Sheets spec for the tabular-review skill, in the corporate-legal plugin of Anthropic's claude-for-legal repository, says that a verbatim quote beginning with `=`, `+`, `-` or `@` must be prefixed with a single quote (`'`) so that Sheets doesn't try to parse it as a formula. The spec calls this a real failure mode: a clause that starts "- The parties agree..." renders as a formula error without the escape. With the prefix, the value written to the cell looks like this:

```
'- The parties agree...
```